Claude Fable 5.1 at `high` effort showed no measurable advantage over Claude Opus 5.5 at `high` when each worked alone on Anthropic's internal defect-search benchmark, run on Claude Managed Agents. Mean F1 was 0.847 for Claude Fable 5.1 and 0.850 for Claude Opus 5.5. The difference, 0.3 points lower for Claude Fable 5.1, has a 95% interval reaching from 1.5 lower to 1.0 higher, so it includes zero. Cost differed a great deal: $716 USD per run against $236 USD.